# Operator handover: what runs in our network for the MCP tunnel

You are taking over our MCP tunnel on Claude Platform, a research preview feature that lets a workspace call Model Context Protocol (MCP) servers in our private network. Here is the inventory.

**Two runtime components, both hosted by us.** The pair is called the tunnel stack.

- *cloudflared* is open-source software from Cloudflare. It opens connections outward only, toward the tunnel edge, and brings Anthropic's encrypted traffic to the proxy.
- *The proxy* comes from Anthropic. Inner TLS, the encryption that begins at Anthropic's back end, terminates here. The proxy also confirms that an upstream IP lies within an allowed range, then forwards the request.

**How a request finds its server.** Routing is by hostname. Each MCP server that we expose has its own name under the tunnel domain, in the form `docs.<your-tunnel-domain>`, and the proxy selects the upstream server from that name.

**Outbound paths that must stay open.**

1. At runtime, cloudflared reaches the tunnel edge (`198.41.192.0/19` and `2606:4700:a0::/44`) on port 7844, over TCP and over UDP.
2. At runtime, the proxy reaches our upstream MCP servers as configured.
3. During provisioning and token rotation, the setup component reaches `api.anthropic.com` on 443 TCP. Leave this rule in place after install, because rotation uses it too.

**If you deploy a stack for another environment,** gather these first:

- a Kubernetes cluster, or a VM that has Docker and Docker Compose
- at least one MCP server running in the private network
- a method for the stack to authenticate to the Tunnels API
- the three outbound paths listed here
- the tunnel itself, which can come from the Claude Console, from the API, or from the Helm chart's setup hook during install